`diligence-issue-extraction`, a skill in Anthropic's claude-for-legal corporate-legal plugin, treats shareholder votes and other corporate approvals needed to close an M&A deal as items for the `closing-checklist` skill. It names §280G cleansing votes, required stockholder consents, required board resolutions, appraisal-rights notice periods and conversion mechanics, along with any other corporate approval the deal needs. For each one, Claude is told to characterize four things: the action, the approval threshold, the statutory or charter source, and the timing constraint.